# Pre-launch checklist for a long-running agent on the Claude Messages API

This list covers agents that use prompt caching (reading an unchanged prompt prefix from the cache) together with compaction at a token threshold (summarizing the conversation once the prompt reaches a trigger size).

- [ ] **Per-request text sits at the end of the newest user turn, past the final cache breakpoint.** A 25-token status line placed there cost $0.59 USD per 20-issue triage run in Anthropic's August 18, 2026 test on Claude Sonnet 5 with the 5-minute cache. At the front of the system prompt it cost $4.24 USD. A re-run produced $0.61 and $4.28 USD.
- [ ] **Cache-breaking edits are grouped on the first request after compaction.** On August 24, 2026, a Claude Sonnet 5 triage agent that switched effort and added a tool mid-session paid $0.20 USD more per session than one that waited for that request (95% confidence interval $0.11 to $0.29 USD). Check newer models first: on November 9, 2026, adding a tool after a compaction drew a 400 error on Claude Opus 5.5 and Claude Fable 5.2 when a thinking block was sent back and `prefix_mismatch_behavior` was `"error"`.
- [ ] **The trigger is sized against the whole prompt.** In the October 21, 2026 test on Claude Haiku 5.5, the system prompt, cache reads and cache writes all counted, and compaction started at the first request that had reached the trigger.
- [ ] **On Claude Haiku 5.5, prompts stay within 100,000 tokens, above which long context prices apply.** With 10,000-token user turns, a 90,000 trigger peaked at 97,269 tokens. The 150,000 default let 15 of 45 replies and all 3 summaries per session exceed 100,000.